"Which searches bring people to our site?" a dental clinic asks its account manager, Irene, an hour before their monthly call. She would like to get Google's search data while staying in Claude.

The Abency plugin, listed in the Claude marketplace, lets users query Google Search Console from Claude. According to Abency, this happens in natural language and without opening any dashboard, through the single connection that covers all of an agency's brands. The Search Console tools in Abency's list share the `gsc_` prefix:

```
gsc_keyword_positions
gsc_list_sites
gsc_search_analytics
gsc_top_queries
```

By their names, they concern keyword positions, the list of sites, search analytics and top queries. Irene's question about which searches matter most lines up with `gsc_top_queries`, and a follow-up about where the clinic ranks lines up with `gsc_keyword_positions`.